# Type Reference: Which Go Type Goes Where in the Anthropic Go SDK

Use this table when you know the value you want to send to the Claude API, or read from it, but not the Go type that holds it.

| Purpose | Type | How it is built or read |
| --- | --- | --- |
| System prompt (`System`) | `[]anthropic.TextBlockParam` | `{Text: "Be very serious at all times."}` |
| Tool list (`Tools`) | `[]anthropic.ToolUnionParam` | `anthropic.ToolUnionParam{OfTool: &toolParam}` |
| Tool outputs | `[]anthropic.ContentBlockParamUnion` | `anthropic.NewToolResultBlock(block.ID, string(b), false)` |
| Streamed text | `anthropic.TextDelta` | `deltaVariant.Text` |

**System prompt.** The field on `anthropic.MessageNewParams` is a slice of blocks, so even a one-line instruction is wrapped in an element that sets `Text`.

**Tool list.** A tool, meaning a function that Claude may ask your code to run, is described as an `anthropic.ToolParam` with `Name`, `Description: anthropic.String(...)` and `InputSchema`. `Tools` expects the union type, so convert a `toolParams` slice first:

```go
tools := make([]anthropic.ToolUnionParam, len(toolParams))
for i, toolParam := range toolParams {
	tools[i] = anthropic.ToolUnionParam{OfTool: &toolParam}
}
```

**Tool outputs.** In the table, `b` comes from `b, err := json.Marshal(response)`, where `response` is your function's return value and `block` is the tool call being answered. The collected slice, `toolResults`, travels as a user message placed behind the assistant's entry:

```go
messages = append(messages, message.ToParam())
messages = append(messages, anthropic.NewUserMessage(toolResults...))
```

**Streamed text.** For an `event` read from a `client.Messages.NewStreaming` stream, the text sits two levels down:

```go
switch eventVariant := event.AsAny().(type) {
case anthropic.ContentBlockDeltaEvent:
	switch deltaVariant := eventVariant.Delta.AsAny().(type) {
	case anthropic.TextDelta:
		print(deltaVariant.Text)
	}
}
```